**How does the Claude API even know my request came from a browser? It answered `CORS requests are not allowed for this Organization`.**

The giveaway is the `Origin` header, which browsers add to the request. This 401 appears when two conditions meet: the request includes `Origin`, and a setting on your organization or workspace blocks requests sent directly from a browser.

The rest of the message identifies the kind of setting. It continues with `because of custom retention settings` only for data retention arrangements such as zero data retention (ZDR), and with `because of its settings` for any other blocking setting. Your credential isn't at fault in either case. Since no change to the browser request fixes the error, send the call from your own back end.